**Q: My script uses the OpenAI SDK. I thought any AI code would trigger the `claude-api` skill, but nothing happened. Bug?**

That is expected. The `claude-api` skill is an Agent Skill with reference material for the Messages API and Claude Managed Agents (beta). It does not activate for code that imports other AI SDKs such as OpenAI, for general programming tasks, or for ML/data-science work.

Manual invocation works in any environment where the skill is installed. Type:

```text
/claude-api
```

You can follow the command with an optional subcommand, such as `migrate`, or with ordinary prose describing what you want:

```text
/claude-api help me add streaming to my Messages API chat app
```